A chief financial officer weighing an acquisition cares less about how big the target is than about how much cash it produces from each dollar of sales. The Financial Summary table in S&P Global's IB/M&A tear sheet, defined in the tear-sheet skill in the GitHub repository anthropics/financial-services, carries both kinds of figures. Its rows are revenue, revenue growth %, gross profit, gross margin %, EBITDA, EBITDA margin %, operating income, net income, capex, free cash flow (FCF) and FCF margin %, with amounts in $M. According to the skill, in an M&A context margins and FCF conversion matter as much as absolute scale, because a buyer is evaluating efficiency and cash generation potential. The margin rows sit directly beneath the amounts they are computed from.